After editing a settings file late at night, a biology postdoc named Elif finds Claude Code behaving strangely. She suspects a typo, but she also wonders whether her CLAUDE.md file or her connected MCP (Model Context Protocol) tools are involved. Her plan is to delete things one at a time until the problem stops.

Running `/doctor` inside Claude Code is the better first step. Version 1.0.51 (July 11, 2025) gave the command the ability to help identify and fix invalid settings files, which addresses the suspected typo. Version 1.0.68 (August 4, 2025) enhanced `/doctor` with CLAUDE.md and MCP tool context for self-serve debugging, which addresses her other two suspects.

If `claude --version` reports 1.0.68 or later, Elif has both improvements and can type `/doctor` before removing anything.